**`ZOOM_MEETING_NUMBER`**

`ZOOM_MEETING_NUMBER` is the `.env` variable that identifies the meeting a Zoom Meeting SDK app will join or start. The Meeting SDK reference in the Zoom plugin for Claude, part of the partner-built folder of Anthropic's knowledge-work-plugins repository, lists its requirement as "Per flow". Its value can be found in the Zoom meeting invite, in the Zoom web portal or through the Meetings API.